**Q: What does `allowed_callers` have to do with data retention on Claude's web fetch tool?**

It switches off the feature that affects eligibility. Web fetch is eligible for Zero Data Retention (ZDR), with restrictions for Covered Models. However, `web_fetch_20260209` and later versions use dynamic filtering, in which Claude runs code on fetched content, and so by default they are not eligible for Legacy ZDR or EFS ZDR. Setting `"allowed_callers": ["direct"]` on the tool turns dynamic filtering off, as in this Python SDK argument:

```python
tools=[
    {
        "type": "web_fetch_20260318",
        "name": "web_fetch",
        "allowed_callers": ["direct"],
    }
]
```

Fetched content is returned in the API response. Separately, website publishers might keep request data, such as fetched URLs and request metadata, under their own policies.